**Values of `output_config.effort`**

The Claude API parameter `output_config.effort` has five values: `low`, `medium`, `high`, `xhigh` and `max`. It sits inside the `output_config` object at the top level of a Messages request. On Claude Opus 5.6 it is the control for thinking depth, and a TypeScript SDK call passes it as follows:

```typescript
const response = await client.messages.create({
  model: "claude-opus-5-6",
  max_tokens: 16000,
  output_config: { effort: "high" }, // low | medium | high | xhigh | max
  messages: [{ role: "user", content: "What is 27 * 453?" }],
});
```